**Reference values in `ant apply` files: path, ID or literal**

Resource files for `ant apply` (Anthropic CLI 2.18.0 or later, Claude Managed Agents) refer to each other by path, resolved relative to the file that contains the reference. An agent lists `skills: [../skills/pr-summary]`, while a deployment writes:

```yaml
agent: ../agents/summarizer.md
environment_id: ../environments/cloud.yaml
```

For a resource that these files don't manage, write its ID, such as `agent_01...` or `env_01...`. Any other value is sent as written. A deployment's `vault_ids` is the exception, accepting `vlt_...` IDs and not paths.